Local files and databases are data sources, search engines and calculators are tools, and specialized prompts are an example of workflows. When an AI application such as ChatGPT or Claude reaches any of these three categories, it gains key information and the ability to carry out tasks. The open-source standard that provides those connections is the Model Context Protocol (MCP).